**`program_error` doesn't say "rate limit"**

`program_error` gives no cause, even when rate limiting or model overload was behind it. In Claude Managed Agents (beta), a thread of a workflow run (the execution of an agent-written program) fails once its `session.error` shows `retry_status.type` as `exhausted`. If the workflow lets that failure end the run, `program_error` is the ending. To learn what happened, read the events of the threads that failed.